Cost Basis Roll Forward (`COST_BASIS_ROLL_FORWARD`) is a TRES Finance report with its own checklist in the tres-report-analyzer playbook for Claude Code. From the Summary tab, Claude compares opening and closing total cost basis, reports total realized gains for the period, and says whether the roll-forward balances. From raw_data, it lists the top 5 assets by realized gains and the top 5 by realized losses, flags rows with non-zero check columns, and gives the total change in unrealized gains across the period.